A podcast network keeps guest names secret until each episode airs. Its developer lists three moments where a name could pass through a Cowork session: the producer's question, the calendar data that an O365 tool sends back, and the answer Claude writes. Which of them can her service inspect?

With Inference hooks, available to Claude Enterprise organizations, her service acts as the AI security server, which returns allow or deny verdicts. The `prompt` event fires once for each governed inference request, before inference starts, so the question is covered; it needs **Check prompts and tool calls**, on by default. The tool result is covered as well, because her server returns a verdict before Claude uses it.

The third moment is outside her reach. Claude's final response to the application is not hooked today, so her rules have to act on what goes in.